The Claude Enterprise MCP tunnel is what gives claude.ai access to private Model Context Protocol (MCP) servers. It is set up separately from the Claude Platform tunnel, a research preview that connects a workspace to such servers for Claude Managed Agents and the Messages API. The Claude Enterprise tunnel has network requirements and a security model of its own.